**Accept Change at Cursor and Reject Change at Cursor**

Accept Change at Cursor and Reject Change at Cursor are a pair of commands in the Claude Code VS Code extension. They apply while you review a proposed edit one change at a time. The first accepts the change where your cursor sits, and the second reverts it. Neither has a keyboard shortcut, and both require version 2.1.275 or later of the extension.